The measured search serves Claude API latency work in which many changes are weighed against each other on an eval. It rests on three assumptions: the project has an eval that covers the workload, the user wants many changes compared, and a budget for measuring is approved or about to be. If any one of the three is missing, the method does not apply, and the project should try one change instead.